**Q: What should I actually write when I ask Claude to build a tracker from my Gmail?**

Cover two things: the information Claude should pull from your inbox, and the thing you want it to create. For a speaker tracker, the first part can be a plain list of fields:

```
Search my Gmail for speaker confirmations and extract their name and company,
what session topic they confirmed, time preference if mentioned, A/V needs,
travel arrangements if they brought it up, whether they've sent their bio
and headshot
```

Then name the output, for example a spreadsheet tracker with formulas, color-coded cells and clear sections. Some background helps too, such as the subject line of your original invitation, roughly when you sent it, and how many people received it. The Gmail integration must be enabled and toggled on in the chat bar.